Building a language-tutoring app alone for eight months left Anika without other founders to compare notes with, and she also worried about missing product news that affected her roadmap.

Claude Startups, Anthropic's program for founders building on Claude, addresses both concerns through its community benefits, listed in the October 6, 2026 announcement. Members get access to events such as Founder House, hackathons and meetups. Anthropic notes that space at these events is limited, so membership does not promise a seat at each one. Members also receive Anthropic's Startup Newsletter, which carries product and ecosystem news and offers a chance to be featured. For a solo founder like Anika, the events supply peers and the newsletter supplies the updates.